Discovering target companies, checking the CRM for relationships that already exist, and drafting personalized founder outreach emails are the three stages of a deal sourcing pipeline in Anthropic's anthropics/financial-services GitHub repository. The relationship check comes ahead of the drafting, and the last stage produces drafts, in line with the repository's statement that every output is staged for human sign-off. Claude is instructed to run these stages after loading the `deal-sourcing` skill, and the instruction comes from the `/source` slash command in the private-equity plugin.